Because of the prefix check, a Claude model switch should leave the system prompt, tools and earlier messages unchanged. On a model with preserved thinking, a thinking block fails this check if the content ahead of it differs, and the request can get a 400 error. One exception exists: a model that doesn't accept system messages. Any switch can land on such a model, including a switch that your code didn't make.